**The evaluation framework in "Classification with Claude"**

The evaluation framework is the measuring setup that the Claude Cookbook guide "Classification with Claude" (May 19, 2024) puts in place before it builds any classifier. It consists of two Python functions: `evaluate(X, y, classifier, batch_size)`, which scores a classifier on the test examples, and `plot_confusion_matrix(cm, labels)`, which draws the categories that get mixed up. With these, different approaches to sorting insurance support tickets can be compared empirically. The results cover overall accuracy and also reveal which specific categories are challenging.